The hiring-screener skill in Anthropic's Small Business plugin distinguishes between declining a job candidate over a fact and declining over a judgment call. When the reason is a judgment call, the skill says the message should stay general, because "Kind and vague beats specific and arguable." It also sets a firm limit for Claude: never write a reason that touches anything on the skill's off-limits list, even when it is phrased as a compliment.